A developer built a transcript viewer for a contract-review agent on the TypeScript Agent SDK. It displayed PDFs by watching for an extra `user` message after each file read. Following an upgrade, that message never arrives.

The contents have moved. Before Agent SDK v0.3.242, Claude Code delivered a PDF's contents as a separate `user` message after the tool result. Now Claude receives them inside the `tool_result` content of the `Read` call, in one of two forms:

- **`pdf` output:** a summary `text` block, then a `document` block.
- **`parts` output:** the summary `text` block, then one block per extracted page. Each is an `image` block, or a `text` block naming the page when Claude Code couldn't render that page as an image.

His viewer should therefore parse the `tool_result` content, handle both forms, and not assume that every page in a `parts` result is an image.